**Blocking every way of starting Remote Control in Claude Code**

An administrator who wants Claude Code to reject `claude remote-control`, the `--remote-control` flag, Remote Control auto-start, and the toggle inside a session needs only one Boolean key. Any settings file can hold it, from `~/.claude/settings.json` to organization-deployed managed settings, and putting it in managed settings enforces the block per device through MDM. Nothing is blocked by default, since the key starts as `false`. The setting is `disableRemoteControl`:

```json
{ "disableRemoteControl": true }
```